Managed Agents on Claude Platform accepts `search_result` blocks, the content type that packages your text with a source and title, in tool results only. A `user.custom_tool_result` event is one example of a place where they are allowed. A `user.message` event can't carry them. This is narrower than the Messages API, where the same blocks may also be sent directly in a user message.